Paring Claude Code down to a small core and adding back only the wanted pieces is the goal Anthropic stated in October 2026 for a planned, gradual change to the product's built-in features. The plan is to move more of them to mods, the TypeScript functions that modify Claude Code. Some had already moved at that point. Anthropic's example was `/diff`, which, being a mod, can be swapped for a user's own version or switched off through `/plugin`.